Whether a deployed agent keeps working while its tool calls run is chosen in Terraform by naming one of two options rather than by filling in values. The options are `enabled` and `disabled`, both optional and both without fields of their own. They are nested under `async_tools` in the Anthropic Terraform provider's `anthropic_beta_deployment` resource. Removing that attribute keeps the current value, so turning the feature off means selecting `disabled` explicitly.

```terraform
async_tools = { disabled = {} }
```